Whether a company already uses Claude Platform or Claude Code on an Enterprise plan, or is still considering one of them, it may want to ask about an arrangement in which Anthropic does not store its inputs and outputs, apart from exceptions for law, misuse and harm. That arrangement is zero data retention (ZDR). Questions about it go to one place for current and prospective customers alike: Anthropic's Sales Team.